**Questions and answers: committed Anthropic spend in the Claude Marketplace**

*What is the Claude Marketplace, and when did it open?*
It is the place where Anthropic brings together plugins and connectors, agents and products, and service partners. Anthropic announced that it was live on September 23, 2026.

*How does a seller's product become something teams can buy with committed spend?*
A company selling a Claude-powered agent or product applies to list it on the Claude Marketplace. Once the listing is in place, teams can pay for it with a portion of their committed Anthropic spend, the spending they have committed to Anthropic.

*Which customers has Anthropic said used a commitment this way?*
The customer spotlight in the launch announcement names three: CodeRabbit, Power Digital and ThoughtSpot.

*What did CodeRabbit do?*
By Anthropic's account, CodeRabbit used the Claude Marketplace to direct part of its Anthropic commitment to Vercel. Vercel is where CodeRabbit's coding agents run.

*And Power Digital and ThoughtSpot?*
Anthropic says both companies put part of their commitments toward Snowflake through the marketplace. Snowflake is where their data lives.

*Did these customers move their entire commitments?*
Anthropic's description says "part of" the commitment for CodeRabbit and says Power Digital and ThoughtSpot "did the same." That matches how it describes purchases of listed agents and products, which draw on a portion of committed spend.